**`tags` on a Compliance API remote session**

`tags` maps each tag key's text to its value's text, covering the tags set on the remote session itself. It appears in the Compliance API's `GET /v1/compliance/apps/sessions/remote` response, which lists Cowork sessions in Anthropic-managed cloud environments. The map is empty when the session has no tags, while the session is in a project, or when its tags aren't served. It can also be empty for a session stored under a customer-managed key, or if the organization's data is kept for a limited time. Empty therefore doesn't always mean untagged.